**`client.json` in the MCP Inspector**

`~/.mcp-inspector/storage/client.json` stores the MCP Inspector's install-level client settings, meaning settings for the whole installation instead of one MCP server. It contains the client metadata URL, the enterprise identity provider (IdP) and the web callback path. The web client's **Client Settings** dialog writes to this same file. Three command-line flags take precedence over what it holds: `--client-id`, `--client-secret` and `--client-metadata-url`.